**Q: How is thinking support structured in the Claude Models API?**

The Claude Models API describes it with the `ThinkingCapability` object, which has two fields. `supported` is a boolean for whether the model supports thinking. `types` is a `ThinkingTypes` object that lists the supported thinking type configurations under four keys: `adaptive`, `between_tools`, `disabled` and `enabled`. Each key holds a `CapabilitySupport` object, which contains one `supported` boolean.

The shape, with illustrative values that describe no specific model:

```json
{
  "supported": true,
  "types": {
    "adaptive": { "supported": true },
    "between_tools": { "supported": false },
    "disabled": { "supported": true },
    "enabled": { "supported": false }
  }
}
```